`GOPRIVATE` and `GONOSUMDB` are Go settings that an agent can write with `go env -w` in a Claude Managed Agents (beta) sandbox on `limited` networking, in order to use modules from hosts outside the well-known public ones. Both stop Go from verifying a module against `sum.golang.org`, the checksum service. For that reason, use them only for hosts you trust.